**Where agent memories are kept on the Claude API**

Agent memories on the Claude API are held in a container that has a name and belongs to the scope of a workspace. That container is called a memory store, written `memory_store` in the API, and it is identified by a `memstore_...` ID. Memory store operations such as archiving are in beta, and example requests to `POST /v1/memory_stores/{memory_store_id}/archive` carry the header `anthropic-beta: agent-memory-2026-07-22`.